**Choosing a data route for Sales Analytics Agent**

The Sales Analytics Agent plugin, listed on the Claude marketplace, prepares a user for a Salesforce pipeline review by showing open deals, changes, and the deal to raise first. Its listing offers four ways to give it data.

1. **A sample.** The listing invites users to try a sample in place of their own pipeline.
2. **A redacted CSV.** A user can supply a comma-separated file with details removed.
3. **The CLI.** A user can connect through the command-line interface.
4. **The included Salesforce server.** A user can connect through the server that comes with the plugin.

The listing attaches a warning to the fourth route. The plugin's skill only reads, but the Salesforce server is not limited to reading. It can create, update and delete any records that the user's account is able to edit.

**Is read-only access required?** If so, block the Salesforce server's write tools. The listing names that step as the way to enforce read-only access, since the skill's read-only behavior does not remove the server's ability to write.

**Does the request involve changing a record?** The plugin's skill, `salesforce-ask`, addresses this case in its own description, which says: "Load for record change requests to check limits." The skill is loaded for such a request so that the limits are checked.